**Update Deployment across three platforms (Managed Agents, beta)**

Update Deployment, `POST /v1/deployments/{deployment_id}`, is the beta Managed Agents endpoint that changes an existing deployment. A deployment is a configured instance of an agent, bound to an environment, credentials, initial events and an optional schedule. The endpoint is callable on the direct Claude API at `api.anthropic.com`, on Claude Platform on AWS, and on Google Cloud (Anthropic managed). The example requests for all three carry an identical JSON body and identical `Content-Type`, `anthropic-version` and `anthropic-beta` headers. What changes is the URL and the authentication, and the AWS request additionally includes an `anthropic-workspace-id` header.